**Choosing the right model-training terms for a Claude account**

Anthropic describes how it uses data for model training in two separate articles, and the product in use decides which one to read.

*Is the account on Claude Free, Pro or Max?* These are consumer products, and a separate consumer article covers them. Claude Code follows the account: when someone uses Claude Code from a Free, Pro or Max account, the consumer article applies to that use too. The commercial rules below should not be assumed to hold for those plans.

*Is the product the Anthropic API, the Console, or Claude for Work on a Team or Enterprise plan?* These are examples of Anthropic's commercial offerings. For them, Anthropic does not train its models on chats or coding sessions unless the customer chooses to take part in the Development Partner Program.

*Has anything been reported to Anthropic or opted in to training?* A commercial user who explicitly reports materials, for example by pressing thumbs up or thumbs down on a response, makes those materials eligible, and Anthropic may use them for training. The same is true of materials covered by any other explicit opt-in to training. This exception stands apart from the Development Partner Program, so a customer outside the program can still have reported feedback used.

*Is a question about commercial use still open?* Anthropic's Trust Center and its Commercial Terms give more information about using the commercial offerings, and they explain how to reach Anthropic on a privacy topic.